Marcus has a script that logs the result of each shell command Claude runs. His company uses Claude Code on Amazon Bedrock. Some log entries have started to arrive empty and early, always when he typed a message while a long build was running.

The script is a `PostToolUse` hook. Claude Code 2.1.359 (January 5, 2027) changed these hooks on Bedrock, Vertex and Foundry, and also when telemetry is off: if the user's message moves a command to the background, the `PostToolUse` hooks run before the command ends, and they get no output.

Marcus wants his log to hold real results, so he keeps commands in place with an environment variable before starting Claude Code:

```
export CLAUDE_CODE_DISABLE_BACKGROUND_TASKS=1
```

With that set, his mid-build messages don't push the command into the background.